Heading into a day of meetings, a buyer at a furniture factory types "pick the cheapest" before she has seen the bids side by side. One hardware supplier has also not answered for a week, and she would like to count them out.

The `approval-gates.md` file of Claude for Manufacturing treats neither as a decision. Generic continuation such as "go ahead," "use your judgement" or "pick the cheapest," said before the comparison was shown, is not a selection. In the `supplier-quote-request` skill, a selection is recorded only when the buyer states it after the comparison was on screen, names a supplier on it and gives a name to record it under.

Silence is not a selection either. An event is never closed, and no supplier is treated as having declined, because a supplier went quiet. If she selects anyway, the record lists the suppliers who had not responded.